**One changed tag, all tags in the reply**

Imagine a job that updates a single tag on a Claude project holding six of them. The response lists the project's complete set of tags, because the Claude Admin API (project tags, beta) returns all of them for any request that sets or removes tags. Narrowing the key's permissions doesn't change this: an Admin API key whose only scope is `write:project_tags` can still learn what tags a project has from those responses.